Comparing two codes is the last check a Claude for Government user makes when signing in to the early access Claude for Microsoft 365 add-in: the one in the browser should match the one that the Claude pane displays in Excel, Word, or PowerPoint. By then the user has typed an agency email address, passed through the agency's identity provider, and acknowledged the U.S. Government system-use notification. With the match confirmed, the button to select in the browser is **Approve**.